At two in the morning, Deshawn, a backend developer, is woken by a notification that checkout requests are failing. He needs to confirm he has seen it, open a formal record of the problem, find out who else is covering the night shift, and later make sure the cleanup work gets done.

Those four jobs match what the incident.io connector for Claude offers. Its Claude marketplace listing says users can declare and triage incidents, ack pages, check who is on call, and track follow-ups without switching tools. "Ack" is short for acknowledge, and a page is the notification that summons a responder. Once the connector is added with the listing's "Add to Claude" option, Deshawn can acknowledge the page, declare and triage the incident, look up the on-call responder, and track the follow-ups from Claude.